Enterprise Frontier Safeguards zero data retention (EFS ZDR) lets the storage owner use Amazon S3 or Google Cloud Storage in its own account. This holds under both of Anthropic's options, whether the company building on Claude manages the storage or its customer does. The storage owner's cloud provider bills it as usual for storage, reads, writes, key operations, and any network transfer.